# Decision guide: AWS credentials or a bearer token for Claude on Amazon Bedrock

Anthropic's SDK clients for Bedrock's `bedrock-runtime` endpoint authenticate with either AWS credentials or a bearer token.

**If your application already holds AWS keys,** pass them. PHP does so through `withCredentials`:

```php
use Anthropic\Bedrock;

$client = Bedrock\Client::withCredentials(
    accessKeyId: getenv('AWS_ACCESS_KEY_ID'),
    secretAccessKey: getenv('AWS_SECRET_ACCESS_KEY'),
    region: 'us-west-2',
    securityToken: getenv('AWS_SESSION_TOKEN'),
);
$message = $client->messages->create(
    maxTokens: 256,
    messages: [['role' => 'user', 'content' => 'Hello, world']],
    model: 'global.anthropic.claude-opus-4-6-v1',
);
echo $message->content[0]->text;
```

**If your team should not manage AWS access details,** choose a bearer token. It suits corporate settings where people need Bedrock without handling AWS credentials, IAM roles or account-level permissions. The token can be delivered in two ways.

The first is the `AWS_BEARER_TOKEN_BEDROCK` environment variable, which the SDK picks up when it resolves credentials from the environment. No secret then appears in code, as in this Ruby client built without arguments:

```ruby
require "anthropic"

client = Anthropic::BedrockClient.new
message = client.messages.create(
  model: "global.anthropic.claude-opus-4-6-v1",
  max_tokens: 256,
  messages: [{role: "user", content: "Hello, world"}]
)
puts message.content.first.text
```

The second is a constructor argument. Python and TypeScript accept the token in the API key option:

```python
from anthropic import AnthropicBedrock

client = AnthropicBedrock(api_key="your-bearer-token", aws_region="us-west-2")
```

```typescript
import AnthropicBedrock from "@anthropic-ai/bedrock-sdk";

const client = new AnthropicBedrock({
  apiKey: "your-bearer-token",
  awsRegion: "us-west-2"
});
```

The PHP and Ruby requests call Claude Opus 4.6. Models numbered 4.6 or lower don't support API version `2026-10-21` on Bedrock, which the latest SDK sends by default, so stay on the last major SDK version before it.